**How to Enable Data Access as a Claude for Education Primary Owner**

This guide is for the Primary Owner, the role that a university's organization designates to manage its Claude for Education accounts.

**Step 1: Know the starting state.** Claude for Education begins with three capabilities turned off:

- Primary Owner Data Exports
- Audit Log
- Thumbs Feedback

Holding the Primary Owner role does not change this default. All three stay disabled until access is requested and enabled.

**Step 2: Confirm that the university has a legitimate need.** The disabled settings reflect Anthropic's default approach to Claude for Education. Anthropic recognizes that universities may have legitimate needs to access data, and the request process exists for those situations.

**Step 3: Contact Anthropic support.** As Primary Owner, you reach out to Anthropic support to request and enable access. The request is the Primary Owner's to make.

**Step 4: Understand what an export may hold.** The access you can request includes user data through data exports. An export may contain a user's conversations with Claude, the files that the user uploaded, and the user's usage patterns.

**A related authority: removing a user.** Apart from requesting data, a Primary Owner can remove a user's access to the Claude for Education account if necessary. The two abilities do different things. A data export concerns what the Primary Owner can obtain about a user's activity, while removal concerns whether that user can keep using the Claude for Education account at all.